A marketing analyst's personal Claude account closed, and an email with a link to his data arrived. He left it in his inbox for two days, and now the link won't open. He wants to ask for a fresh copy the way he once did from Settings > Privacy.

That route isn't available. When a Claude data export link was sent because a personal account closed, the export can't be repeated. If such a link has expired (links last 24 hours from creation) or fails to open, the step to take is to contact Support, and to do so soon. After the account's data has been deleted, the export can't be sent again. An owner of his organization may need to reach out on his behalf, so he should be ready to ask one for help.